A business student is writing about what pushes a company to overhaul how it helps its customers, and she needs a dated example with concrete symptoms.

Lyft's situation in 2023 supplies one. That year Lyft reached what Anthropic's case study calls a critical inflection point. Customer contacts to support were at an all-time high, expectations were rising, and the support experience was not keeping pace. Riders and drivers waited 30 to 40 minutes to connect with an agent. Once they got through, agents in some instances were juggling three or four customers at the same time and could not give any one person their full attention. Elyse Hovanesian, Lyft's Product Lead for AI in Support, said: "We were in a really tough spot." Lyft went on to adopt Claude for its support assistant.